**The standalone copy of a moved Claude Design project**

The standalone copy is the version that remains at claude.ai/design after a Claude Design project moves to Claude. It becomes read-only for everyone, and that change can't be undone. The project's chats and comments don't travel with it; they stay in this copy and can be read there until the standalone version closes on December 14, 2026. Most sharing does carry over to Claude.